**When uploaded files leave the Claude API**

Two events end the retention of a file uploaded to the Claude API: an explicit deletion, or the arrival of the file's configured expiration. Until one of them happens, the file remains stored. Neither HIPAA readiness nor zero data retention (Legacy ZDR or the beta Enterprise Frontier Safeguards ZDR) covers this storage, which is provided by the Files API at `/v1/files`.